**What exactly has Anthropic tested on macOS?**

*Before I deviate from the usual memory store setup for a self-hosted Claude Managed Agents worker, I want to know where the tested ground ends.*

Anthropic has tested the setup on macOS 26.7.1 using the `ant` CLI worker, and the only link target it has tested is `/System/Volumes/Data/mnt`. That directory is where the `/mnt` symbolic link points, so that the worker can reach `/mnt/memory` despite the read-only root volume. The location is not mandatory, and you may choose another. If you do, change the path in the `mnt` line of `/etc/synthetic.conf` so it matches your choice, and keep in mind that you're then on an untested location. Memory stores in self-hosted sandboxes are in beta.